Dan's firewall team dislikes wildcard entries and asks whether `*.frame.claudeusercontent.com` really has to be on the list. Dan operates runners for a Claude Code self-hosted environment, which runs cloud sessions inside his company's network and is in public beta on Team and Enterprise plans.

That wildcard, on port 443, is needed only when the Artifact tool is available for sessions in his organization. Whether it is available by default varies by plan. If his developers use the tool, the entry stays. If they don't, Dan can switch the tool off on the runner itself by setting this environment variable:

```
CLAUDE_CODE_DISABLE_ARTIFACT=1
```

The variable keeps the Artifact tool disabled regardless of the organization setting, so his sessions have no need for the host even if the organization later makes the tool available.